A faulty key policy on an AWS KMS key shows up on Claude Platform on AWS when the key is attached to a workspace, not earlier when it is registered. Attaching runs an encrypt/decrypt round that serves as the check, and there is no standalone validation step. This applies to customer-managed encryption keys (CMEK), which are managed in the Claude Console or through IAM-authorized external key endpoints.